After his script renames the access set that Claude uses in a film crew's scheduling channel on Slack, Wei wants it to print a confirmation line with the stored name and a timestamp. He needs to know what comes back.

The access set is a Claude Tag Bundle. A successful call to Update Bundle, `POST /v1/organizations/claude_tag/bundles/{bundle_id}` in the Claude API's beta Claude Tag organization API, returns HTTP 200 with a `BetaClaudeTagBundle` object:

```json
{
  "id": "id",
  "created_at": "2019-12-27T18:11:19.117Z",
  "description": "description",
  "display_name": "display_name",
  "instructions": "instructions",
  "type": "bundle",
  "updated_at": "2019-12-27T18:11:19.117Z"
}
```

The fields shown are `id`, `created_at`, `description`, `display_name`, `instructions`, `type` (with the value `"bundle"`) and `updated_at`. Wei's script reads `display_name` and `updated_at` straight from this response and prints them beside `id`.